Matter management, contract lifecycle management, spend, intake, documents and a knowledge base are the functions that one vendor in the Claude marketplace says it combines in one unified platform for corporate legal departments. That vendor is LawVu. Its marketplace entry calls the product the legal operating system for in-house corporate legal teams.